**"Claude isn't available in channels shared across your Enterprise Grid" (Claude Tag)**

"Claude isn't available in channels shared across your Enterprise Grid" is a reason that Claude Tag, the Claude app in Slack, can give when it declines a request. It means the request needed Claude to act in a Slack channel shared across more than one workspace in your Enterprise Grid. Claude writes this refusal in its own words, so the exact wording may differ, and it appears in whichever conversation you made the request. To get the work done, point the request at a channel that belongs to a single workspace, or move the conversation to one.